Querying an app's data, updating its entity schemas and iterating on a project that already exists can all be done without leaving Claude, according to a listing in the claude.com marketplace. The apps in question are those made with Base44, which the listing calls an AI-powered app builder. The integration credited with these abilities is the Base44 connector.